**Disabling an identity provider account: effect on open Claude Enterprise sessions**

Disabling a member's account in the identity provider is a way to keep that member out of a Claude Enterprise organization that requires single sign-on. Done alone, it might not end sessions that are already open. For that reason the lockout follows a set order:

1. Sign the person out of the identity provider.
2. Sign them out of Claude, which the Admin API supports in beta.
3. Remove them from the organization or disable their account.